Session `metadata` is where the Chat SDK × Claude Managed Agents quickstart recommends recording ownership for production use. The resolved user ID is written into a session's `metadata` when the session is created. `listSessions` and `ownedSession` then filter on that value. The result is per-user scoping: one user cannot list another user's conversations and cannot replay them either.